# Design note: what a pull request author controls in Code Review

Code Review is Claude's reviewer for GitHub pull requests on Team and Enterprise plans. This note separates what the author of a change can influence from what stays out of their hands.

**Starting a review by activity.** In a repository set to review automatically, an author can cause a review by opening a pull request or pushing to it. Draft pull requests and pull requests from forks are excluded from that trigger. A push also doesn't guarantee a fresh pass, because Code Review keeps the earlier result after some pushes.

**Starting a review by comment.** A comment command such as `@claude review` requires write access to the repository. A contributor without that access can't start a review this way.

**Setting the instructions.** `REVIEW.md` is a file in the repository that tunes what Code Review flags. The review follows the version on the base or default branch. It never follows a version that comes from the pull request's own changes. Suppose an author adds a line to `REVIEW.md` in their pull request that tells the reviewer to ignore a directory they modified. That line has no authority over the review of that pull request.

**Changing code through the review.** A review has read-only access to the repository and pushes no commits, so fixing a finding is left to people on the team. The read-only limit describes access inside a review. The Claude GitHub App, through which reviews reach the repository, carries a broader permission set that is shared with other Claude features.

**Merging.** On its own, a review neither approves nor blocks the pull request. A Claude Approvals policy file sets who has to approve based on the review's result.